`toolrunner.NewBetaTool` in the Anthropic Go SDK builds a tool for Claude from an explicit `anthropic.BetaToolInputSchemaParam`, which gives full control over the schema. It takes a name, a description, the schema and a handler, the function that executes the tool. It returns only the tool, with no error value, unlike `NewBetaToolFromJSONSchema` and `NewBetaToolFromBytes`.

```go
weatherTool := toolrunner.NewBetaTool(
	"get_weather",
	"Get current weather for a city",
	anthropic.BetaToolInputSchemaParam{
		Properties: map[string]any{
			"city": map[string]any{
				"type":        "string",
				"description": "The city name",
			},
		},
	},
	handler,
)
```